**Q: If I ask Claude in a channel to look at Vercel logs, it's borrowing my Vercel login, right? I assumed it acts as whoever asked.**

No, it doesn't act as you. With the Claude Tag Vercel connector, Claude connects to Vercel with its own credential, not a person's. An admin supplies that credential when adding the connector, by entering a Vercel access token in the field named "Claude's access token". The token should be created from a dedicated Vercel team member seat and scoped to the team rather than to a personal account. Claude uses that credential to check deployment status and logs in channels where the connector is on.